**Which SSH algorithms were on the way out for the Code tab in Claude Desktop? I maintain some old hosts and want the dates.**

Claude Desktop v19.39161.1 (December 17, 2026) deprecated older SSH methods in two steps.

- From January 4, 2027, Claude might not connect to hosts that offer only `diffie-hellman-*` key exchanges or that need a DSA key.
- From February 1, 2027, the app's built-in SSH client might drop `ecdh-sha2-nistp256` and `curve25519-sha256`.

The second step concerned only the built-in client, which is used on some Windows computers. Both were worded as things that may happen from those dates. For your older hosts, check which key exchanges each one offers and whether it depends on a DSA key, and include the February pair if Windows computers connect to it.